**Q: From what I've gathered, `ant` CLI code is supposed to leave a caller's request alone and let the API do its own validating. Is that what the review rules actually enforce?**

Yes. REVIEW.md in the anthropics/anthropic-cli repository tells reviewers to report as Important, on top of functional bugs, a client-side copy of validation that the API does. It gives the same label to code that validates, reorders, defaults or drops part of a request the caller built. A related rule covers unfamiliar values: code that fails on an enum member, union variant or field that the current version does not know is also reported as Important.